Renaming a field is Kwame's task for the afternoon, and it runs through three packages: the shared library defines it, the API returns it, and the web app displays it. He usually opens a terminal in one package, and he is unsure where to start Claude Code for a change this wide. He also fears that starting at the top will load every package's instructions immediately.

Launching `claude` from the repository root is the right choice when a task spans multiple packages or subsystems. From the root, Claude has access to every file. Only the root CLAUDE.md, the repository-wide instruction file, loads at launch. The files in subdirectories, such as `packages/api/CLAUDE.md` and `packages/web/CLAUDE.md`, load on demand during the session.

When Kwame's next task stays within one package, starting from that subdirectory is the better fit.